**Q: I heard the Chat tab left beta for third-party Claude Desktop deployments. Does that mean it's now switched on for all our users?**

No, it stayed opt-in. Claude Desktop v1.21459.0 (2026-07-14) removed the Beta designation from two third-party (3P) keys, `chatTabEnabled` and `chatAdvancedFileAnalysisEnabled`, which made the Chat tab and advanced file analysis generally available. Availability was unchanged by that release, and both features remain opt-in. What changed was the label, from beta to generally available. A deployment that hadn't opted in did not gain the Chat tab or advanced file analysis just by updating; those two keys are still where you opt in.